**`terraform destroy` got refused on our EFS setup. I only want Anthropic out. Now what?**

The Enterprise Frontier Safeguards (EFS) file marks the KMS key, S3 bucket, bucket settings and bucket policy `prevent_destroy`. Don't delete their blocks as a workaround: the next apply destroys those resources unless you first ran `terraform state rm` on them.

Read "Stop using your bucket" in Anthropic's documentation, then remove just the seven roles and their policies, using your original region and values (plus `user_profile_id`, if you applied with it):

```bash
AWS_REGION=us-east-1 terraform destroy "-target=aws_iam_role.anthropic" \
  "-target=aws_iam_role.transcripts_and_review" \
  -var "bucket_name=<bucket name>" -var "organization_id=<organization id>" \
  -var "region=us-east-1"
```

Transcripts and review files keep expiring; retained data remains until you delete it.